**Claude Platform on AWS: reading a 401 or a 402**

Claude Platform on AWS gives two Claude API errors an AWS-specific side. A 401 `authentication_error` signals a credential issue, and on this platform it can also indicate a problem with your AWS credentials or your SigV4 signature. A 402 `billing_error` signals an issue with billing or payment information, and the place to check your payment details is AWS Marketplace.